`budget_tokens` should stay constant across a conversation if prompt cache hits matter. In extended thinking, Claude Platform's deprecated `"enabled"` type, a changed budget makes cached messages miss, and cached tools and system prompts can miss too. A Claude Sonnet 4.6 conversation with a breakpoint in the first message shows it: request 1 (budget 4,000) wrote 1,370 tokens, request 2 (budget 4,000) read 1,370, and request 3 (budget 8,000) read 0 and wrote 1,370 again.